Re-reading gains nothing when a read halted because the next step was a write, or because all of its calls came back as errors: no read in the estate-and-tax-brief skill makes a write, and a repeat would run into the same errors. The skill, from Anthropic's Claude for Financial Advisors plugin, therefore forbids a second dispatch in these cases. Whatever was filled goes into the brief unchanged, while every empty field is marked "— pending [system]" along with the reason the read supplied. The return handled this way is labeled `PARTIAL`.